The advisor tool in Claude Code is deprecated. Anyone who wants to go on using it once it turns off can do so on v2.1.353 or later by setting `CLAUDE_CODE_ENABLE_DEPRECATED_ADVISOR` to `1`. Placement matters: the shell, user settings and managed settings all work, whereas a copy in project or local settings is disregarded. An entry in `~/.claude/settings.json` looks like this:

```json
{
  "env": {
    "CLAUDE_CODE_ENABLE_DEPRECATED_ADVISOR": "1"
  }
}
```